The pull request is one line long: a newer Claude model name in a board-game rules assistant, with the note "should save money." The reviewer asks what else was checked.

Upgrading to a newer Claude model for cost reasons is still a migration, and three steps follow the string change. First, deal with the target model's breaking changes. Second, re-run the prompt audit, the review of the prompts, skills and tool descriptions that the app sends. Third, sweep effort again, testing the effort levels beginning at the new model's default, since defaults and supported ranges vary by model.

The sweep matters for the savings: in Anthropic's published runs the cheapest upgrade was often the new model at a lower effort setting. A lower bill is not guaranteed, though, so the developer measures cost per completed task on real rules questions before merging.